**Choosing a scrolling action in the beta Messages API**

Two kinds of scrolling exist in the browser toolset of the Claude platform's beta Messages API, and the kind of target tells them apart. Bringing a known element into view calls for a reference target such as `{"type": "ref", "ref": "ref_7"}`, and the action that accepts it is `scroll_to`. Scrolling at a point in the viewport requires a coordinate target such as `{"type": "coordinate", "x": 120, "y": 500}`, which is the only target type that the action named `scroll` allows. Both actions belong to the toolset named `browser`.